**Q: I'm following along with the Rust MCP weather server and wondering how it actually talks to the weather service. Any special headers?**

It sets two, User-Agent and Accept. The Model Context Protocol example sends its National Weather Service calls through one generic `reqwest` helper:

```rust
async fn make_nws_request<T: DeserializeOwned>(url: &str) -> Result<T> {
    let client = reqwest::Client::new();
    let rsp = client
        .get(url)
        .header(reqwest::header::USER_AGENT, USER_AGENT)
        .header(reqwest::header::ACCEPT, "application/geo+json")
        .send()
        .await?
        .error_for_status()?;
    Ok(rsp.json::<T>().await?)
}
```

The helper makes a GET request, calls `error_for_status()`, and deserializes the JSON body into `T`. The `USER_AGENT` constant is `"weather-app/1.0"`. The `get_alerts` tool uppercases the state code and requests `{NWS_API_BASE}/alerts/active/area/{state}`, where `NWS_API_BASE` is `https://api.weather.gov`.